**Why MCP servers without task support kept working**

No version negotiation was needed to introduce tasks to the Model Context Protocol in their experimental `2025-11-25` form, because the new functionality only added to what existed. A request arriving at a server with no task support still has a complete, valid set of parameters, so the operation proceeds normally and the task details are disregarded. Those details can be skipped because they sit in `_meta`. The reasoning appears in SEP-1686 (Tasks), dated 2025-10-20, a historical record that leaves authoritative requirements to the current specification.